**Q: Our Microsoft 365 tenant is in GCC High. Can we deploy Claude for Outlook the same way a commercial tenant would?**

Not with Anthropic's multi-tenant application, which exists only in the global cloud. Tenants in GCC High, DoD, or 21Vianet have to register their own Microsoft Entra application and pass its client ID to the add-in as `graph_client_id`.

A second setting, `graph_cloud`, names the cloud your tenant is in:

| Tenant | `graph_cloud` |
| - | - |
| Commercial or GCC | `global` (default; may be omitted) |
| GCC High | `us-gov-high` |
| DoD | `us-gov-dod` |
| 21Vianet (China) | `china` |

Yours is `us-gov-high`. The add-in can detect GCC High and 21Vianet at sign-in, so the value is optional there, whereas DoD tenants always need it.